**Should a session start with a rubric and an opening message together?**

No, pick one way to begin. In Claude Managed Agents the deciding question is whether the job produces a single checkable thing, such as a report, a dataset or a pull request. If it does, the default applies: send a rubric of gradeable criteria through `user.define_outcome`. If the job is a conversation, an ongoing series of requests or an update to an external system's records, begin with `user.message`. Using both events to kick off the same session is ruled out.